Download errors in Claude Desktop SSH remote sessions mean that the device running the app couldn't download a program for the remote host. The message contains `(server binary)` for the remote server or `(cli archive)` for the engine. If the network blocks `downloads.claude.ai`, allow that address. When allowing it is impossible and the SSH hosts run Linux on x64 or arm64, install Claude Desktop with the offline installer.